**Two kinds of Compliance API data, one control**

Local session transcripts, which come from apps such as Cowork and Claude Code running on users' machines, switch from a 6-year default to the organization's own period once a finite custom conversation retention period is set. Chats, files, and projects from claude.ai follow the organization's retention policy too, although a user's deletion can remove them earlier. Both kinds of Compliance API data depend on the same claude.ai setting, located on the Data and privacy page under **Organization settings**.